Ingrid builds an internal dashboard for a museum's research staff. One screen only needs to show where a saved note lives and when it last changed; another screen has to display the note's whole text. She had been downloading the full text for both screens and discarding it on the first.

The Claude API's beta memory endpoints have an optional query parameter named `view`, of type `BetaManagedAgentsMemoryView`, that decides whether a `memory` or `memory_version` in the response includes its `content`. With `full`, the text comes along. With `basic`, `content` is `null`. For the overview screen, Ingrid asks Retrieve a Memory for the lighter form:

```bash
curl "https://api.anthropic.com/v1/memory_stores/$MEMORY_STORE_ID/memories/$MEMORY_ID?view=basic" \
    -H 'anthropic-version: 2026-10-21' \
    -H 'anthropic-beta: agent-memory-2026-07-22' \
    -H "Authorization: Bearer $ANTHROPIC_API_KEY"
```

The detail screen uses `view=full`.